Faced with a long configuration file, a developer at a solar-panel installer wants to know which lines need her own values. Claude should be able to use her company's manuals server and its search server, both MCP servers reachable from Kubernetes.

She is installing MCP tunnels on Claude Platform (research preview) with the Anthropic Helm chart and programmatic access, where the chart authenticates through a Workload Identity Federation rule. Three things go into `values.yaml`. `api.wif.federationRuleId` takes the rule's ID, which starts with `fdrl_`. `api.wif.organizationId` takes the organization ID. `gateway.config.routes` takes one entry per upstream MCP server.

```yaml
api:
  wif:
    federationRuleId: "fdrl_..."
    organizationId: "00000000-0000-0000-0000-000000000000"

gateway:
  config:
    routes:
      docs: http://docs-mcp.internal:8080
      search: http://search-mcp.internal:8080
```

A tunnel outside the organization's default workspace also needs `api.wif.workspaceId`.